**Automatic cache marker lands on a thinking block and the Claude API rejects it**

*My wrapper adds a prompt cache breakpoint to the first block of the previous assistant turn. Since thinking came on, requests fail:*

```text
messages.{i}.content.{j}.thinking.cache_control: Extra inputs are not permitted
```

A response that includes thinking starts with a `thinking` block, so your wrapper now marks that block. Thinking blocks can't carry a cache breakpoint, and the result is this 400 `invalid_request_error`.

Change the wrapper to check each block's `type`, skip thinking, and put `cache_control` on a later block. You lose nothing by moving it, because the thinking that comes before the marked block is cached along with it.